**I'm signed in to the Claude Console as Developer on Claude Platform on AWS. I can see our limits but want to change them. Who can?**

Someone using the Admin role. Developer has read access to usage, cost, and rate limit information, while Admin can request higher rate limits from the **Rate limits** page. Admin is also the role that sets monthly spend limits, both for the organization and for its workspaces, on the **Spend limits** page.

Two compliance areas on Claude Platform on AWS need Admin as well. One is the **Compliance** page, where the Compliance API is turned on. The other is the **HIPAA compliance** card on the Data retention page, which is for organizations with an active private offer.